# Worked example: tracing one member's settings in Claude for Government

A member reports being asked to sign in again in the middle of active work. The administrator uses **Compare config across levels** on the **Config** page of the Claude for Government admin portal. Choosing a member there shows each level's value and the one that applies, which makes it the place to look when sign-ins come more often than intended.

**Step 1: check both session settings.** The administrator reviews **Session idle timeout** and **Maximum session length**. The member was active, so attention goes to the second, which ends a session regardless of activity in all products. It has no maximum by default and accepts 60 to 525,600 minutes (365 days).

| Level | Maximum session length |
| - | - |
| Tenant | 10,080 minutes |
| Organization | 1,440 minutes |

The organization's value is valid, since a level may set or shorten the maximum. It could not have lengthened it past the tenant's 10,080.

**Step 2: explain the timing.** The organization saved 1,440 minutes that morning, and the member had signed in two days earlier. The maximum counts from the original sign-in, so the session was already too old and ended when it picked up the change. The agency's identity provider determined whether the member had to authenticate again or passed straight through.

**Step 3: answer a second question.** The member also asks whether the agency has saved an **Allowed network hosts** list, the hostnames that tools may reach, for them. In the same view, the administrator selects **Final only** and reads **Set by**. It shows **Anthropic default**, so the agency has saved no list for this member.